**Q: Our help widget runs on Claude and has to reply in full sentences, so returning IDs won't work for us. Is there still a way to limit output for a non-promptable offering?**

There is, and it has two parts. First, have Claude draw its answers exclusively from your own content, such as your help articles. Second, use the Claude API's citations feature to check every reply against that content.

The order is important: the check happens before the reply is shown to the end customer. That verification step is a limit in your product, which a non-promptable offering needs beyond a system prompt. Keep in mind that a request using citations can't use structured outputs as well.